How do you get more or less reasoning from Claude when thinking is adaptive? On the Claude API the answer is the effort setting, not a number of tokens. A leftover budget field isn't ignored: the whole request fails with a 400 `invalid_request_error` until you take the field out and set effort. The field at fault is `budget_tokens`, and the message that names it is `thinking.adaptive.budget_tokens: Extra inputs are not permitted`.